Six weeks of crop-planning conversations were in a farm software company's dashboard on Friday. By Monday a fresh pull returns none of them, and the developer finds no event that explains the loss. An agronomist mentions that he cleaned out a recurring Claude job he no longer used.

That cleanup is the cause. When a user deletes a scheduled task, the sessions that its runs started are deleted with it. The Compliance API's remote session endpoints, available to Claude Enterprise organizations, do not return a session after deletion, and those sessions cannot be recovered through the Compliance API. The Activity Feed does not record these deletions, nor the deletion of the task, which is why the search for an event found nothing.

Retrying the request will not bring the transcripts back. For the jobs that remain, the developer can export wanted transcripts on a regular schedule.